**I think I found a security hole in the Anthropic SDK for Rust. Should I just open an issue on the GitHub repo like I would for any other bug?**

No. The security policy of the anthropics/anthropic-sdk-rust repository, kept in its SECURITY.md file, asks anyone who discovers a security vulnerability in the project to report it responsibly, and it says plainly: "Do not open a public GitHub issue." The repository's README does invite issues for suggestions, bug reports, feature requests and general thoughts, but a vulnerability belongs elsewhere. The policy gives two reporting routes for it: an email to security@anthropic.com, or Anthropic's HackerOne submission form.